**Before my agent starts a workflow, should I set up a thread per worker and copy the input files into each one?**

Neither step is needed. In Claude Managed Agents (beta), a workflow is a program the agent writes to run many agents, and a workflow run is one execution of it. The server creates a session thread for each agent at the point the workflow needs it. All of those threads work in the session's sandbox, so they already see one common set of files, including the files of any memory store the session mounts. Conversation history is the part that isn't shared: every thread has its own.